A user who wants Claude to create a lead in Close CRM can allow only safe writes, while a user who wants Claude to edit or delete data would allow full writes. This choice is made during setup, and enabling writes at all is optional. Both levels are described in the Claude marketplace listing for the Close MCP server, which links Close to Claude through the Model Context Protocol (MCP).